An online-course tester has Claude step through lessons, capturing the screen after each slide. Short lessons pass every time. Longer ones die partway through, even though the captures are the same size from first slide to last.

The cause is image counting in the browser use tool (`browser_toolset_20260801`). When a request holds more than 20 images, a stricter per-image size limit takes effect, and the count includes screenshots and `zoom` images sitting in earlier results of the conversation. An image over that limit, or over the model's own image size limits, makes the Claude API return `invalid_request_error`, because the API doesn't downscale toolset images.

Resizing is the job of the executor, the application code running the browser. It should shrink each capture before returning it, sized for both limits, with the stricter one in mind for any session that may pass 20 images.